# How to summarize creation and comment activity per artifact

Three activity types from the Claude API's `GET /v1/compliance/activities` endpoint each carry a `claude_artifact_id` string, so they can be grouped by artifact.

1. **Pick the types.** `claude_artifact_created` marks an artifact's creation, with a tagged ID like "claude_artifact_01HX...". `claude_artifact_commented` records comment activity on a published artifact by the user in `actor`, without the comment text, which stays with the artifact. `claude_artifact_comments_viewed` records that the artifact's comments were viewed.
2. **Request them.** Pass the types in the `activity_types[]` query parameter.
3. **Page to the end.** A page can hold fewer than `limit` activities while `has_more` is `true`, so continue until `has_more` is `false`.
4. **Group the records.** The Python function below takes the parsed `data` items collected from all pages.

```python
from collections import Counter, defaultdict

def summarize(activities):
    out = defaultdict(Counter)
    for a in activities:
        kind = a.get("type")
        if kind == "claude_artifact_created":
            out[a["claude_artifact_id"]]["created"] += 1
        elif kind == "claude_artifact_commented":
            out[a["claude_artifact_id"]][a["comment_action"]] += 1
        elif kind == "claude_artifact_comments_viewed":
            version = a.get("claude_artifact_version_id")
            out[a["claude_artifact_id"]][("viewed", version)] += 1
    return out
```

Views are keyed by version here. In a comments-viewed record, `claude_artifact_version_id` names the version whose comments were served and is given only when known, so the key can contain `None`.

The comment counts are keyed by `comment_action`, which has 15 possible values: "create_thread", "reply", "edit_comment", "delete_comment", "delete_thread", "move_thread", "resolve", "asked_resolve", "session_resolve", "reopen", "activate_thread", "deactivate_thread", "send_to_claude", "unsend_to_claude" and "unspecified".